A developer who would prefer not to name retry models can leave the choice to the reason for the refusal. Each refusal from Claude Opus 5.6 has a category, reported in `stop_details.category`, and server-side fallback (beta) can select the retry model from that category. This is no guarantee of an answer: where a category lacks a default model, the caller receives the refusal. To get this behavior on a supported platform, send the beta header `server-side-fallback-2026-07-01` and give `fallbacks` (C#/Go: `Fallbacks`) the value `"default"`.